**Who removes an invisible character from a PowerShell command**

Claude gets rewrite instructions in the error itself when Claude Code's PowerShell tool rejects one of Claude's own commands for containing U+FEFF or U+180E, so no action falls to the user. A skill or command file is different: the invisible character sits in the file, and someone has to locate it there and delete it. To tell the two cases apart, look at what precedes the invisible-character message. The file case is introduced by `No shell command in <name> was run`.